**`auth.environment_variable.networking`**

`auth.environment_variable.networking` is part of the `anthropic_beta_vault_credential` data source in the Anthropic Terraform provider (public beta), and it describes the outbound hosts that a vault credential's secret value is substituted on. It has two nested attributes. `unrestricted` has no fields. `limited` has `allowed_hosts`, a List of String naming the destination hosts of the outbound requests that the credential's secret is substituted into.

```
auth.environment_variable.networking
  limited
    allowed_hosts (List of String)
  unrestricted
```